If a Claude Plugins API upload ends with no reply or a server error, look up what exists before sending the files again, because they may already be saved. This applies to every `5xx` except a `503` carrying `registration_pending`, where storage is certain. It also applies to an unexplained `404`: check your IDs and the other possible causes first, since a `404` upload is almost never stored. Looking things up requires read access, so give the uploading API key a read scope as well as `write:plugins`.